**Q: I added `activity_types=user.signed_in` to my Claude for Government Compliance API request, but I'm still getting every kind of event. What am I missing?**

The square brackets. The filter is named `activity_types[]`, and the filter for who performed an action is `actor_ids[]`. If you send `activity_types` or `actor_ids` without `[]`, the API ignores the parameter, which explains your unfiltered results.

To pass more than one value, repeat the parameter:

```http
GET https://<claude-for-government-host>/gateway-api/v1/compliance/activities?activity_types[]=user.signed_in&activity_types[]=user.role_changed
x-api-key: <your-compliance-api-key>
```

That request returns only sign-in and role change events. `actor_ids[]` works the same way: repeat it once per actor, and the API returns only events performed by the listed actors.